To take a service account out of a workspace from the command line, first obtain an `org:admin` OAuth access token, for example through `ant auth login --scope org:admin`, and use it as the bearer value. An Admin API key is not accepted in that position. Then send a DELETE with both IDs in the URL:

```bash
curl https://api.anthropic.com/v1/organizations/service_accounts/$SERVICE_ACCOUNT_ID/workspaces/$WORKSPACE_ID \
    -X DELETE \
    -H 'anthropic-version: 2026-10-21' \
    -H "Authorization: Bearer $ANTHROPIC_API_KEY"
```

This request calls the Claude API endpoint named Remove Workspace From Service Account.